A purchasing officer wants an assistant that looks up suppliers on the web and then emails them. Should it press send by itself? Jason Clinton, Anthropic's Deputy CISO, uses nearly this case in his CISO's guide to agentic AI. When a personal agent handles email but takes web search results as part of its input, he calls it an excellent default to allow only drafts to be created, never sent externally and automatically without human review. The open web counts as untrusted content, since an attacker could plausibly write or alter it.

His general rule is to keep connectors on the corporate side of the corporate/production data boundary or, if they access untrusted sources, to require human review for any destructive or one-way decision. Data that must cross the boundary should go through DLP (data loss prevention) or DSPM (data security posture management) controls.